**Permissions for user-level messaging in Zoom Team Chat**

A Zoom app that messages at the user level, rather than as a bot, needs permission to send and read messages and to list and manage channels. Sending is granted by `chat_message:write` and reading by `chat_message:read`. Listing channels takes `chat_channel:read`, while creating and managing them takes `chat_channel:write`. These are the Team Chat API scopes, and the developer enters them by hand on the Scopes page of the app. The list comes from the team-chat environment setup guide of the Zoom plugin for Claude, kept in anthropics/knowledge-work-plugins under `partner-built/zoom-plugin`.